Owen keeps a spreadsheet of the libraries used in the open-source PHP forum that he maintains, with a column for each one's license. An old row lists Anthropic's PHP library under MIT, and a contributor tells him that the entry looks out of date.

Both of them are partly right. The Anthropic SDK for PHP, the `anthropic-ai/sdk` package for accessing the Claude API, is licensed under the Apache License, Version 2.0. It changed to that license from the MIT License, and two things stay under MIT: versions released before the change, and third-party contributions merged before the change. Owen therefore records Apache 2.0 as the project's license and adds a note about both exceptions. Which license applies to a given release depends on whether it came out before or after the switch.